**Q: Quickest way to launch Claude Code in its own worktree? And where do the files end up?**

Pass `--worktree` and a name:

```bash
claude --worktree feature-auth
```

The short form of the flag is `-w`. That one command creates a git worktree, which is a separate working directory with its own files and branch, and starts Claude Code inside it.

By default, the location is `.claude/worktrees/<name>/` at the root of your repository, and the new branch is called `worktree-<name>`. For the command above, the files land in `.claude/worktrees/feature-auth/` and the session works on the branch `worktree-feature-auth`.